**Q: Sorry if this is basic, but `check-mail` on my self-hosted Claude Managed Agents server prints an error with the word `lookup` in it. Did I get the password wrong?**

Start with the address, not the password. Three pieces of text share one fix: `lookup`, `i/o timeout` and `connection refused`. For any of them, in `check-mail` output or in the server log, do two checks.

First, reread `mail.host` and `mail.port` for mistakes. Second, make sure that the Managed Agents server can reach that host and port directly. A successful test from your laptop doesn't answer that, because the server itself has to reach them.

Restart the server once the problem is fixed. For a wrong user name or password, the message to look for is `the server answered 535`.